**Outcome or message for a scheduled agent that touches outside systems?**

*Two Claude Managed Agents deployments: one closes stale tickets, the other writes a report and emails it. Both act externally, so both start with `user.message`, correct?*

Half right. The ticket agent should start with `user.message`, because work that changes records in outside systems (filing, escalating or closing tickets) leaves no artifact for the grader to score. The report agent is different. A run that produces a report, a dataset or a PR keeps its `user.define_outcome` start, even if it afterwards emails or posts the result. The deciding question is whether a gradable artifact exists. In both cases the starting event goes in `initial_events`, the list that kicks off each run of a scheduled deployment (beta).